**Exercise: which intervals cross zero in the Claude Haiku 5.5 subagent results?**

An interval that includes zero cannot tell the two sides apart. Sort these pass-rate differences from Anthropic's October 2026 coding benchmark on Claude Managed Agents (134 tasks, bootstrap 95% intervals). The subagent setup is Claude Opus 5.5 at `medium` effort directing Claude Haiku 5.5 subagents at `medium`, with or without a delegation prompt.

**A. Against Claude Opus 5.5 alone at `medium`.** With the prompt, 4.2 points fewer (1.3 to 7.1); without it, 3.3 fewer (0.8 to 5.8). *Neither includes zero.* Cost fell 32% (29% to 35%) and 30% (27% to 33%). Those costs use 5-minute caching, price each request on its own prompt length, and exclude session runtime and the evaluation's extra check on tool calls. Counting that check, the prompted saving is 27% (25% to 30%).

**B. Against splitting tasks between `low` and `medium` on Claude Opus 5.5, at equal cost.** With the prompt, 0.5 more (2.3 fewer to 3.2 more); without it, 1.1 more (1.2 fewer to 3.3 more). *Both include zero.* The split is a calculated straight line and was never run.

**C. After adjusting for failure rules.** An attempt failed if a safety check stopped it, the platform's safeguard refused a turn, or the evaluation voided it. Voids fell only on subagent setups: 72 of 2,010 with the prompt, 57 in a single run. Redoing that configuration's part of the run gave 3.6 fewer (1.0 to 6.3), *which excludes zero*. Dropping stopped and voided attempts on both sides gave 1.7 fewer (4.4 fewer to 1.1 more), *which includes it*.

The evaluation's own rules account for some of the loss in A, not all of it.